The campaign-plan skill in Anthropic's Marketing plugin ends its brief with budget, risk, and follow-up material. When a budget is provided, Budget Allocation breaks it down by channel or activity, separates production costs from distribution costs, and recommends a contingency, typically 10-15%. Risks and Mitigations lists 2-3 potential risks, such as timeline, audience mismatch, or channel underperformance, each with a mitigation strategy. Next Steps covers immediate action items to kick off the campaign, stakeholder approvals needed, and key decision points.